**Q: I like the idea of Claude reading a thread, doing research and saving a note, but my team lives in Slack. Does this only work with iMessage?**

It isn't limited to iMessage. Claude can connect to a variety of communication tools, Slack among them, and the same read, research and save pattern applies once the tool is connected. A work version of the request looks like this:

"My team's been chatting about a workshop in Slack. Read those messages, research venue options nearby, and save a planning timeline to my Notes."

Claude reads the workshop discussion, looks up nearby venues and writes the timeline. Saving to Apple Notes runs through the "Read and Write Apple Notes" extension of Claude for Desktop on a Mac.